**Q: MCP-app widget shows a blank rectangle. No error. Cause?**

For that symptom, the `build-mcp-app` skill in Anthropic's `mcp-server-dev` plugin names one root cause: the `script-src` directive of the iframe's Content Security Policy (CSP) blocks esm.sh from fetching the transitive `@modelcontextprotocol/sdk` dependencies. Widgets run in a sandboxed iframe inside the host (Claude Desktop or claude.ai), and the CSP violation is reported only in that iframe's own console, which is why the host looks silent. The fix is to inline the `ext-apps/app-with-deps` bundle, the self-contained browser build of `@modelcontextprotocol/ext-apps`, directly into the widget's HTML.